**There seem to be two Claude offerings on AWS and two on Google Cloud. Who runs which?**

Each of those clouds has one offering that Anthropic operates and one that the partner operates.

On AWS, Claude Platform on AWS is Anthropic-operated, while Amazon Bedrock is partner-operated. Bedrock is documented under two names: Claude in Amazon Bedrock (`bedrock-mantle`) and Claude on Amazon Bedrock (`bedrock-runtime`).

On Google Cloud, the parenthetical tells you: Claude Models on Google Cloud (Anthropic managed) is Anthropic-operated, and Claude Models on Google Cloud (Google managed) is partner-operated.

Microsoft Azure has Microsoft Foundry, which is Anthropic-operated. That makes three Anthropic-operated platforms and two partner-operated ones, and the features available vary among them.